Seeing only the connector usage that came from Claude Code means passing the value `claude_code`; the other surfaces are `chat`, `cowork`, `office_agent` and `chat_cowork_unified`, the last of which works only where Chat and Cowork unified is available. These five strings are the allowed values of the `product` filter on Get Connector Usage, the beta Claude API endpoint that Claude Enterprise organizations query with a `read:analytics` key:

```
GET /v1/organizations/analytics/connectors?date=2026-03-02&filter[]=product:claude_code
```